Marcus, a freelance UX designer, starts each new AI chat by improvising a paragraph about his client work. Some days he mentions his deadlines, and other days he forgets. He would never bring a new contractor onto a project so haphazardly.

What he needs is a builder brief, taught in the first lesson of Claude Academy's "AI Fluency for builders" course. A builder brief is a reusable context document that a builder gives AI at the start of any project, and the course compares it to onboarding an AI collaborator. It carries the builder's values, constraints and context. Marcus first answers four self-reflection questions on his own, then drafts the brief with Claude or any AI assistant, and pastes it into future sessions. He should keep it handy while studying, because exercises throughout the course reference it.